On his first day, an intellectual property paralegal is told to deal with "the copyright thing" and cannot remember which option the firm's drafting command needs.

He is using `/ip-legal:takedown`, a skill in the ip-legal plugin of Anthropic's anthropics/claude-for-legal repository. It has three modes, each chosen by a flag:

- `--send` drafts a §512(c)(3) takedown notice, which asks for content to be pulled.
- `--respond` triages a takedown that someone sent you.
- `--counter` drafts a §512(g)(3) counter-notice, which seeks to put content back.

He can also leave the flag off and type only this:

```
/ip-legal:takedown
```

With no flag, the skill tells Claude to ask once: "Are we sending a DMCA takedown, triaging one we received, or drafting a counter-notice?" His answer identifies which of the three modes applies.